Default effort is not uniform across Claude models. Effort is a level chosen per request on the Claude Platform, one of the levers that exchange cost for intelligence. Claude Opus 5.5 has `medium` as its default, and Claude Sonnet 5.5 has `high`. Anthropic's cache duration measurement reflects the difference: it ran Claude Opus 5.5 at its default `medium` and also at `high`, and ran Claude Sonnet 5.5 at its default `high`.